At a regional bookstore chain, a contractor pushed a deployment folder to a public repository by mistake. The folder belonged to the Claude Enterprise MCP tunnel that connects Claude to the inventory server, and it included the `data/` directory. The team wonders whether replacing one token is enough.

This case calls for the full compromise response, which shuts the tunnel down and replaces it. Two kinds of exposure trigger it:

* A connect token and a setup token could both have been exposed.
* The private key of the certificate authority (CA) or of the server certificate could have been exposed, or the `mcp-tunnel` Secret or `data/` directory that can hold such a key.

The bookstore's leak matches the second entry. Possible exposure is enough to qualify, so the Owner and the engineer who runs the tunnel stack start the response together.